**`ext-auth` and `ext-apps`: starting points for MCP extension work**

`ext-auth` (github.com/modelcontextprotocol/ext-auth) and `ext-apps` (github.com/modelcontextprotocol/ext-apps) are example repositories where Model Context Protocol (MCP) extension specifications can be reviewed. Reviewing the specification is step one of four when adding extension support to an MCP client. It comes before declaring support in the client's capabilities, implementing the extension's protocol requirements, and submitting a pull request to the MCP Extension Support Matrix.